**Putting a picture and a question in one message**

To ask Claude about a PNG through the Claude API, a developer places the picture and the question in the same user message as separate blocks. The question goes in a text block. The picture, encoded as a base64 string (`image_bytes` in this Python example), goes in the block marked `"type": "image"`, which is called an image block.

```python
image_block = {
    "type": "image",
    "source": {
        "type": "base64",
        "media_type": "image/png",
        "data": image_bytes,
    }
}
text_block = {"type": "text", "text": "What do you see in this image?"}
```